Writing tests, debugging failures and navigating complex codebases are the kinds of work that, by Anthropic's account, engineering teams found AI could handle in 2025. Anthropic described them as examples of entire implementation workflows. Looking ahead, the company forecast a significant expansion of these capabilities during 2026. Both the look back and the prediction appeared on January 21, 2026, in the article "Eight trends defining how software gets built in 2026."